**Why the approving code owner can focus on intent and risk**

A code owner approving an agent-written pull request (PR) can spend attention on intent and risk when the mechanical evidence is already attached. That evidence is toolchain output that Claude produced and pasted, whether the `make test` results, a build log or a screenshot diff. Reviewers and later auditors can see it in the PR's check run, and it also sits in the session transcript that the OpenTelemetry export sends on to the organization's observability stack. Anthropic describes this arrangement in the feedback-loop play of its AI-native SDLC playbook, dated August 21, 2026.